A tool added to a private MCP server does not appear in a running Claude Managed Agents (beta) session when that server is wrapped as custom tools. Wrapping means that the worker in a self-hosted sandbox acts as the MCP client and the server's tools are declared on the agent. That worker, `EnvironmentWorker` in the Python, TypeScript, and Go SDKs, reads the tool list a single time when it starts. The arrangement rests on declaration: nothing is discovered at runtime.